An angel investor wants a daily digest of startup funding rounds, and he notices that yesterday's perfect digest is wrong today. Known-good answers age out by design for fresh-data recurring tasks such as news, raises or monitoring. For these tasks, Anthropic's launch-your-agent skill for Claude Managed Agents treats the rubric, the Outcome's list of checks that a grader scores each run against, as the eval itself.

The skill still keeps one reference file. At close, the day's first verified output is saved as `evals/case-01/expected.md`. That file is a regression baseline for the next version of the agent, something to compare against after a change. It is not a permanent golden answer, so the investor should not expect later digests to match its content.